**Recording approval and affected customers**

When no parts reached a customer, a row in the claude-for-manufacturing quality register holds an empty list for affected customers; otherwise the names come from containment. The row also notes where the nonconformance report (NCR) stood on approval at the moment the row was written, copying one of `draft`, `approved` or `rejected` from the NCR. In the quality register record contract in Anthropic's claude-plugins-official repository, these values go in the fields `customers` and `approval_state`.